`POST /v1/agents` creates an agent in Claude Managed Agents (beta), and it has to be called before any session exists, since every session references a pre-created agent. Call it once and store both `agent.id` and `agent.version`. Later changes go through `POST /v1/agents/{id}`, which updates the existing agent and bumps its version when the update changes something. An agent managed with `ant apply` is the exception: edit its file and re-run the command, because an update made outside the files makes the next `ant apply` refuse to run.